**Q: I'm writing tickets for our move from Claude Opus 5.5 to Claude Opus 5.6. How should I break down the append-only work?**

The work prepares Messages API code for the prefix check, which verifies that the `system` prompt, `tools`, and messages before a returned thinking block are unchanged. It has five steps:

1. Find the edits your code makes to earlier turns.
2. Replace each edit with its append-only pattern.
3. Send every thinking block back in its original position, including empty blocks and progress updates (`thinking` blocks holding text between tool calls).
4. Pin MCP tool lists (beta) if you use the MCP connector.
5. Run the prefix check test on Claude Opus 5.6.

Testing can begin on Claude Opus 5.5, but that run doesn't cover progress updates or MCP tool lists.